**Runbook: Piloting and Rolling Back Custom Roles on Claude Enterprise**

*Scope.* This runbook is for a Claude Enterprise organization moving members from built-in roles (User, Admin, Owner) to "Custom," the setting under which permissions come from groups assigned to custom roles.

*Why a pilot is possible.* Built-in and custom roles coexist. Members left on a built-in role keep that role's permissions and are unaffected by custom roles, so one team can move first. Owners and Primary Owners keep full access to all features throughout.

*What the migration changes.*
- Features meant for only some members still need their organization-level toggle on, because a feature that is off there is unavailable to everyone regardless of role. Enabling one requires the Owner role. Keep a list of the toggles you turn on.
- A member switched to "Custom" gives up the access of their previous built-in role. This matters when delegating admin permissions, which apply only to members in a custom role and can't be added to a User, Admin, Owner or Primary Owner.

*Rollback, if the role structure proves misconfigured.*
1. Turn off any organization-level features that were enabled as part of the migration.
2. Change the affected members back to their earlier built-in role, for example User. Changing member roles requires User Management set to Manage if you are working from a custom role.
3. Expect an immediate result: those members regain the static permissions of the built-in role, and custom role permissions stop applying to them.
4. Correct the roles and groups, then migrate the members again.

A member list exported as CSV from Organization settings > Members before the migration serves as the reference for restoring access.